One shutdown script covers every occasion at a vending-machine operator whose restocking assistant reaches internal tools through a private link to Claude. A teammate asks whether an emergency and a planned retirement really call for the same command.

For an MCP tunnel on Claude Platform (research preview), the answer depends on how the tunnel stack is deployed. Under Docker Compose there are two commands:

```bash
# Suspected breach
docker compose down --timeout 0

# Planned decommissioning
docker compose down
```

Under Helm, a single command serves both cases:

```bash
helm uninstall mcp-tunnel -n mcp-tunnel
```

The operator runs Compose, so its script needs two branches, with `--timeout 0` on the breach path. Stopping the stack is only the first step of either procedure, and both go on to archive the tunnel. Claude Enterprise has its own steps for these tasks.